# Comparison: CircleCI's CLI and Dashboard Versus the Claude Connector

A CircleCI user normally reaches information about CI/CD (continuous integration and delivery) pipelines in one of two ways: the CircleCI CLI, a command-line interface, or the dashboard. The CircleCI MCP Server, offered as a connector on the Claude marketplace, adds a third route. MCP stands for Model Context Protocol.

**What stays the same.** The data is unchanged. The marketplace listing describes the server as giving access to the same pipeline, workflow, job and artifact data that the CLI and dashboard provide.

**What differs.** The interface is conversational. The server is remote and hosted by CircleCI, and it connects Claude directly to the user's pipelines, so that the work happens through natural conversation instead of CLI commands or manual dashboard digging.

**Tasks through the conversational route**

| Need | What the listing says Claude can do |
|---|---|
| Understand a broken build | Pull that build's failure logs and help explain what went wrong |
| Trace a test failure | Dig into a job's test results to pinpoint which tests failed and why |
| Control compute costs | Identify underused resource classes to help right-size compute |
| Get build outputs | List the artifacts that builds produced, so they can be retrieved without searching the UI |

The first two rows deal with troubleshooting an individual run. The last two belong to what the listing calls broader pipeline health and efficiency work.